**Briefing: three Claude API betas for long conversations (September 1, 2026)**

Anthropic's Claude changelog announced three API betas on September 1, 2026, in an entry titled "Change effort and instructions partway through a long conversation." The betas are per-message effort, turn-scoped system messages, and progress notes from thinking, and together they give developers more control over long conversations.

**Per-message effort.** Effort no longer has to stay at one setting for a whole conversation. A developer adds a system message carrying `output_config.effort` inside `messages`, and the turns that follow use the new effort. The prompt cache is preserved through the change. At the time of the announcement, this beta worked on Claude Fable 5.1, Claude Mythos 5.1, and Claude Opus 5 on the Claude API.

**Turn-scoped system messages.** "Turn-scoped" describes a system message that is rendered for a single turn. Setting `clear_at` to `next_user_message` makes the message render for the current turn only. Afterward it stays in the conversation history, where it has no token cost.

**Progress notes from thinking.** With `thinking.display` set to `updates`, the API returns the short progress notes that Claude writes between tool calls. Anthropic's stated purpose is that an application's users have something to read while an agent works.

The first two betas concern system messages: one changes effort from a given point onward, and the other confines a message to one turn. The third concerns what an application gets back to show its users during an agent's run of tool calls. All three were released as betas for API accounts.